While sorting a competitor's portfolio, a junior associate finds a patent number beginning with `RE` and is unsure whether it belongs with the ordinary patents or with the design patents she has set aside. The prefix marks a reissue patent. The `fto-triage` skill in the ip-legal plugin of Anthropic's claude-for-legal repository, which runs a freedom-to-operate first look at potentially blocking patents, lists `RE` alongside `D` (design) and `PP` (plant) as prefixes that Claude must flag.

The reissue entry differs from the other two. The skill says to treat a reissue as a utility patent, the kind it analyzes, with two added flags: §252 intervening rights and the recapture rule. Design patents are instead sent to design patent counsel and plant patents to plant-patent counsel. As with everything the skill flags, patent counsel decides.